**Q: I'm tempted to put everything my agent remembers into one big memory store. When is it worth splitting it up?**

Split it when parts of the memory have different owners or access rules. A Claude Managed Agents session can attach up to 8 memory stores (beta), and three patterns are common. The first is shared reference material: standards, conventions and domain knowledge go in one read-only store attached to many sessions, separate from each session's own read-write store. The second mirrors your product's structure, with a store per end user, team or project while all sessions share a single agent configuration. The third separates lifecycles, such as a store that outlives any single session or one you archive on its own schedule.